# Support conversation: moving a Claude plugin from a few testers to the whole organization

*A member of a Claude Enterprise organization asks a colleague for help with a plugin he uploaded in claude.ai.*

**Dev:** I shared my plugin with three testers. Now I want it in the organization's library. Where do I start?

**Priya:** Go to your plugins list at claude.ai/customize/plugins/yours, open the plugin, and select **Publish to org** at the top of its page. Our Owner set **Publishing** to **Requires review**, so that submits it for an Owner's approval.

**Dev:** What if the Owner says no?

**Priya:** Then the plugin's page shows the date it was denied and the reason the reviewer gave. You aren't locked out. **Publish to org** comes back, so you can revise the plugin and send a new request.

**Dev:** One of my testers has moved to another project and shouldn't keep the shared plugin. Do I need an Owner for that?

**Priya:** No, you handle it yourself. Select **Share** on the plugin once more and take that person off the list of people with access.

**Dev:** Will the plugin keep working for her afterward?

**Priya:** The plugin you shared stops loading for her once you remove her. The other two testers stay on the list and keep it for as long as you share it with them.